**Q: Which form of RCP exception is actually known to pass Test setup for an Enterprise Frontier Safeguards bucket?**

The account-wide one. For customer-owned storage on Amazon S3 in Enterprise Frontier Safeguards (EFS, in beta), Anthropic has seen **Test setup** in the Claude Console pass only when the resource control policy (RCP) exempts its whole AWS account, `804820989669`. That form is the condition line `"aws:PrincipalAccount": "804820989669"`, and it frees every principal in the account from the deny statement, across all the actions and resources that the statement covers.

A narrower exception should be enough, but Anthropic hasn't seen the test pass with one. If you write a narrower version, run **Test setup** to learn whether a policy still blocks Anthropic.